A contracts manager has been logging offers and counteroffers on a vendor dispute for weeks without interruption. Today the company decides to say yes, and she wonders whether recording that works the same way.

It does not. The `matter-update` skill in the litigation-legal plugin of anthropics/claude-for-legal has a settlement-acceptance gate. It applies when the company is accepting a settlement offer, executing a settlement agreement, or authorizing acceptance in principle. Merely logging an offer made or received, or a counter, does not trigger it. At the gate, Claude reads the user's role from the plugin's `CLAUDE.md`, and a user whose role is Non-lawyer is asked whether an attorney has reviewed the settlement. The skill's instruction is firm: "Do not log the acceptance or flip materiality on acceptance basis without an explicit yes."